**Credential looks right, yet removing an admin returns a bare 400 without any error code. Should I give up on the API?**

Run two checks first. When an Admin API request about an admin returns a 400 with no `error.details.error_code`, look at the credential and at the address it's sent from.

A token from signing in with the `ant` CLI works if you're an admin and, when IP allowlisting is on, you send it from a listed address. A federation rule's token doesn't work, even with `org:admin`. An API key works only with the exception for API keys turned on, and a personal or service account key also needs an admin as its linked account.

If you meet those conditions, your organization might not support managing admins through the API. Try the Claude Console instead.